**Still pinned to `claude-sonnet-4-6`. Must I upgrade to get citations on my own retrieved passages?**

No upgrade is needed. `claude-sonnet-4-6` supports search result blocks (`"type": "search_result"`), the Claude Platform feature for citing your own content. The supported models, by family:

- **Fable:** `claude-fable-5-2`, `claude-fable-5-1`, `claude-fable-5`
- **Mythos:** `claude-mythos-5-2`, `claude-mythos-5-1`, `claude-mythos-5`, `claude-mythos-preview`
- **Opus:** `claude-opus-5-6`, `claude-opus-5-5`, `claude-opus-5`, `claude-opus-4-8`, `claude-opus-4-7`, `claude-opus-4-6`, `claude-opus-4-5-20251101`
- **Sonnet:** `claude-sonnet-5-6`, `claude-sonnet-5-5`, `claude-sonnet-5`, `claude-sonnet-4-6`
- **Haiku:** `claude-haiku-5-5`, `claude-haiku-4-5-20251001`

Whichever of these you choose, set `"citations": {"enabled": true}` on the blocks, because citations are disabled by default.